An application using tools with the Claude API might filter the assistant turn's content blocks by type before sending them back. Thinking blocks that no longer match the original response can bring a 400 `invalid_request_error`. To avoid it, return each one unchanged, even when its `thinking` field holds nothing, and keep two types in the filter: `thinking` and `redacted_thinking`.